**Timeline of a Zoom Cobrowse SDK session**

The zoom-cobrowse-sdk skill in the partner-built Zoom plugin (GitHub repository anthropics/knowledge-work-plugins) describes a customer flow and an agent flow. Merged into one sequence, they run as follows.

1. **Customer page loads.** The CDN script provides `ZoomCobrowseSDK`, and the page calls `ZoomCobrowseSDK.init(settings, callback)`.
2. **Customer starts.** The page requests a JWT with role_type=1 from the developer's server and passes it to `session.start({ sdkToken })`.
3. **A PIN appears.** The `pincode_updated` event fires, and the customer gives the 6-digit PIN to the agent.
4. **Agent opens the portal.** The agent's page obtains a JWT with role_type=2 from the developer's server and points an iframe at the Zoom agent portal using that token.
5. **The sides connect.** After the agent enters the PIN, `session_joined` fires in the agent flow and `agent_joined` fires in the customer flow.
6. **The session is active.** Real-time synchronization begins. The agent sees the customer's browser and has annotations, remote assist and zoom.
7. **If the customer refreshes the page,** the `init` callback can read `session.getSessionInfo()`. A `sessionStatus` of `'session_recoverable'` means `session.join()` rejoins the previous session; any other status calls for `session.start({ sdkToken })`. Recovery is possible for 2 minutes, and then the session ends.
8. **The session closes.** It ends with `session.end()` or when the agent leaves, which the agent does with the "Leave Cobrowse" button.

A developer can play both roles. The skill's test uses two separate browsers, or one incognito and one normal window: start on the customer page, copy the PIN into the agent page, then try annotations, data masking and remote assist.